**Decision guide: connectors or a folder of samples for a /my-voice profile**

Before Claude Cowork can describe how you write and save that profile as a /my-voice skill, it needs your writing. There are two ways to supply it.

**Choose connectors if you are happy for Claude to read from your tools.** A connector lets Claude work directly with one of your systems, so you add one per tool you want it to use. You decide the permissions and access. The "Write in my voice" workflow runs almost entirely this way, which is why a working folder is optional.

**Choose a folder if you would rather not connect mail.** Export writing samples, such as sent emails and documents you are proud of, into a folder like Personal / Writing-Samples, and point Claude at that folder instead.

**Use the folder for one more purpose when you want a particular shape.** Dropping an example you like into the working folder gives Claude something to match, in both structure and voice. An all-hands update you wrote earlier could serve as the example for the next one.

Two practices apply on both routes:

- Create a project. It is what keeps the voice profile and your later corrections attached, no matter where the samples came from.
- Add "flag anything you're not confident about" to a drafting prompt. The flags tell you where to look first when you review.